Subagents and teammates in Claude Code can run on a different model from the main conversation, and version 2.1.317 (November 3, 2026) changed which effort level they use in that case. They began to use the saved effort level of their own model, or that model's default, instead of the session's effort level.